Code that consumes a streamed Claude Messages API response may need to know when the message begins and when it is done. Each moment has a single event. Metadata about the message comes in the opening one, `message_start`, and completion is marked by the closing one, `message_stop`. A TypeScript SDK loop can react to both:

```typescript
// stream comes from client.messages.stream({...})
for await (const event of stream) {
  if (event.type === "message_start") console.log("started");
  if (event.type === "message_stop") console.log("complete");
}
```